**Diagnosing a request that failed**

An accountant tells the support desk that Claude for Excel "just broke" halfway through a request, and he cannot remember the message. The support engineer has been asking users to reproduce such failures on a call.

If the company routes Claude for M365 telemetry to a custom OpenTelemetry collector, she can look up the turn instead. Every user turn has a root span, `agent.query`, sent when the turn ends, including when an error ends it. On failure, that span carries two extra attributes: `error.name`, the exception class name, and `agent.query_phase`, the phase at failure. Grouping failed turns by both shows which errors recur and at what stage.

Custom collectors are available to Claude Enterprise organizations and to direct-provider deployments on Amazon Bedrock, Google Cloud Vertex AI, Microsoft Foundry, or an LLM gateway.